Holding a credit token from a refused Claude request and queuing the retry in a batch will not earn the discount, because tokens are not redeemed there. The reverse also holds: refused requests that were submitted in a batch come back without tokens to spend. Both limits apply to batch processing under fallback credit, the Messages API beta (`fallback-credit-2026-07-01`) that reduces the price of retrying a refusal on another model.